**Q: I'm tempted to set `CLAUDE_STREAM_IDLE_TIMEOUT_MS` high on our Claude apps gateway and forget about it. Is there a downside when the backend is actually stuck?**

Yes, developers wait longer on a hung upstream. If an upstream hangs while the Claude apps gateway keeps sending pings, plan for up to two streams of the full pings-only length before Claude Code gives up on streaming.

With an upstream other than `provider: anthropic`, each stream can stay on pings alone for about 7.5 minutes longer than the value. At the default `300000`, that means up to two streams of about 12.5 minutes each. At `1800000`, it means up to two streams of about 37.5 minutes each. Size the value to your longest thinking pause when you know it.